**I've been using `Client::from_env()` in my Rust app, but now I need to pass the API key myself and route Claude calls through our gateway. Do I need a different client?**

No. The Anthropic Rust SDK (in beta) has a builder for configuring the client in code. Start from `ClientBuilder::from_env()`, chain the settings you want, and finish with `build()`. This sets the API key:

```rust
let client = ClientBuilder::from_env()
    .api_key("my-anthropic-api-key")
    .build()?;
```

For the gateway, chain `base_url()` before building, which points the client at a different address:

```rust
let client = ClientBuilder::from_env()
    .base_url("https://gateway.example.com")
    .build()?;
```

`ClientBuilder` is imported from the `anthropic` crate. Note the `?` after `build()`: building the client returns a result that you have to handle.